Which thread of a multiagent session cost the most? Claude Managed Agents (beta) answers that on the thread itself, whose `usage` (C#, Go: `Usage`) reports its cost at list rates as `list_cost` and its active time as `active_seconds`. In Java and PHP these are `listCost` and `activeSeconds`; in C# and Go, `ListCost` and `ActiveSeconds`. Don't rebuild the session total from those figures. Runtime cost for the session is missing from them and rounding happens separately per thread, so the sum won't match exactly. The authoritative total is the session's own `list_cost`.